Nested skill consent in SEP-2640, the Model Context Protocol (MCP) Skills Extension (created 2026-04-23, status Final), makes approval strictly per skill. A nested skill is another `SKILL.md` inside a skill's file space, and approving the outer skill does not approve it. Activating a nested `SKILL.md` requires fresh, explicit user consent. Its frontmatter is not covered by the outer approval either: the nested skill's `allowed-tools` field, which declares tools available while it runs, has no effect unless that nested skill is activated under its own approval.